**Q: Does the Cowork built-in browser have weaker safeguards than the Claude in Chrome extension? We're deciding which to allow on our Team plan.**

They run the same safety layers. Both the browser built into the Claude Desktop app and Claude in Chrome, the extension that works in a user's own Chrome browser, apply three protections. Claude prompts for permission on a per-site basis before acting on a new site, a blocklist covers high-risk sites, and every action goes through safety checks. The practical differences lie elsewhere: the built-in browser is separate from users' logins unless they import them, while the extension works with accounts they're already signed in to.